Preparing for interviews, a graduate wants a clear row-by-row path from a company's operating profit to the cash flow figure used in a valuation.

The DCF Inputs tab in the initiating-coverage skill (equity-research plugin, Anthropic's anthropics/financial-services repository) shows that path in Step 7 of Task 2. It starts from EBIT (earnings before interest and taxes) and the tax rate to reach NOPAT (net operating profit after tax). It then adds depreciation and amortization (D&A), subtracts capital expenditures (CapEx), and subtracts the change in net working capital (NWC) to arrive at unlevered free cash flow.

```
EBIT                    XX
Tax Rate                X%
NOPAT                   XX

Add: D&A                XX
Less: CapEx             (XX)
Less: Chg in NWC        (XX)

UNLEVERED FCF           XX
```

The template repeats this build for each year from 2025E to 2029E as input for the valuation in Task 3.